**Secrets travel in headers, and the credential must say so**

Request headers are the only place where the egress gateway of self-hosted Claude Managed Agents will put a real secret value. URLs and request bodies never receive one. An environment variable credential, which leaves just a placeholder in the sandbox, has to declare the same thing when it is created on your server. The declaration can't be skipped, and the sole accepted JSON value is `{"header": true}`. The field that carries it is `injection_location`.